# One browser, two representations

When an application offers Claude the Claude API's browser use tool (`browser_toolset_20260801`), knowledge about tabs exists in two forms. The application holds the facts and sends them as structured data. Claude reads sentences. The API converts the first form into the second, and the structured form never reaches Claude directly.

The structured form is a content block of type `browser_state`, placed inside a `tool_result`. It has a `tabs` array and may also have a `state_changes` array:

```json
{
  "type": "browser_state",
  "tabs": [
    { "tab_id": "t1", "title": "Recipes", "url": "https://example.com/recipes" },
    { "tab_id": "t2", "title": "Shopping list", "url": "https://example.com/list", "active": true }
  ]
}
```

The array is a snapshot of everything open once the call has finished, including tabs that the call never touched. A snapshot with any entries has exactly one marked `"active": true`, and the rest may omit the field. With nothing open, `tabs` may be empty.

Returned as the answer to `list_tabs`, the block above becomes this text, with two spaces before each tab line:

```text
Available tabs:
  • tab_id t1: "Recipes" (https://example.com/recipes)
  • tab_id t2: "Shopping list" (https://example.com/list) (current)
```

The `(current)` marker goes on the active tab alone. An empty array produces `No tabs available`. In later calls, Claude names a tab by the `tab_id` shown in this text.

The conversion explains a rule about the four tab management members, `new_tab`, `switch_tab`, `close_tab` and `list_tabs`. Since the API composes the wording, a successful result contains a single `browser_state` block and has no text or image beside it. A failed call inverts the arrangement: the application writes ordinary error text, sets `is_error: true`, and sends no block.